A dashboard for a solar installer's site-survey assistant shows no bucket linked at all, even though only one of the two destinations in the request had a problem.

That is how the Admin API attach request for External Storage behaves (customer-owned storage in Enterprise Frontier Safeguards, beta). A failed check on the bucket in `transcripts_storage` returns a 400 error and changes nothing, so `safeguards_storage` from the same request isn't attached either.

When the code is `storage_verification_failed` and `failed_checks` holds one object whose `check` is `transcripts_support`, the cloud matters. On Amazon S3, resending doesn't help, and the `message` says why. On Google Cloud Storage, do what the `message` says and resend. An `already_registered` check, or an error saying that storage can't be attached for transcripts yet, goes to the Anthropic account team. Any other check is fixed as its `message` says before resending.